**Q: Top-level shape of `lesson.json` in `k12-lesson-plan-creation`? And where does it live?**

It is one file with two top-level keys. `shared` is a registry where content is registered once, and `documents` is an array in which each document is authored as free-form `sections` made of `blocks`:

```
{
  "shared": { … },
  "documents": [ … ]
}
```

Claude writes the file in the working folder. On the Word output path, the render command also copies it beside the finished documents. For a concrete model, the skill in Anthropic's anthropics/k12-teacher-skills repository includes `references/example_lesson.json`, which is a filled-in worked example.